Before any analytics tracking is designed, two things come first in this workflow: a justification that is ready to show stakeholders, and a map of the product's entities and value flows drawn from a scan of the code. In the Product Tracking Skills plugin, the justification comes from `/product-tracking-business-case`, and the codebase scan and map then come from `/product-tracking-model-product`.